**Ending the "does Tuesday work?" chain**

A product manager needs half an hour with five colleagues and has been trading emails about availability for two days.

The Claude for Outlook add-in can find the time. He asks something like "Find 30 minutes with Dana and the Fernwood team next week". Claude checks free/busy, the calendar data that shows when someone is booked, for everyone whose calendar he can see. It proposes slots that respect working hours and existing holds.

Claude then drafts the invite into Outlook's native appointment form with attendees, subject, and agenda filled in. He reviews it and sends it himself, because the add-in never sends mail or invites.

Claude for Outlook is generally available on Pro, Max, Team, and Enterprise plans, not on Free. It does not run on Outlook for iOS or Android.